**When a plugin command cannot find a bundled file**

Existence, path and permissions are the three things to inspect when a Claude Code plugin command cannot locate one of its own scripts or templates. The file has to be present in the plugin directory, its path has to be right when measured from the plugin root, and its permissions have to let it be read or executed. Anthropic's plugin-dev plugin gives this advice in its command-development skill, for paths that start with the plugin-directory variable `${CLAUDE_PLUGIN_ROOT}`, such as:

```markdown
!`node ${CLAUDE_PLUGIN_ROOT}/scripts/analyze.js`
```